Before touching anything that changes what the model can do, a Claude API project has five ways to shrink its bill at the same output quality. It can use prompt caching, practice input-token hygiene with a prompt audit as one part, tidy its loops through loop hygiene, apply output-token hygiene, and use batch processing. These five are known as the free wins, and they come before every lever that trades intelligence for cost.